The Default Workspace is a valid choice for `workspace_id` when the Anthropic Terraform provider targets Claude Models on Google Cloud (Anthropic managed). You can also point `workspace_id` at another workspace, made either in the Claude Console or with the `anthropic_workspace` resource. If Terraform creates it, the resource goes in a separate configuration from the one whose provider block uses the ID. In every case, find the workspace's ID and write it in the block, since the argument is required with `platform = "google_cloud"`.